An infrastructure engineer at a research institute is handed a new AI tool to deploy and starts drafting a request for a cloud tenancy, as he would for most software. For Claude Science, that is the wrong first task.

Claude Science runs locally as a daemon, a program that runs in the background on a host machine. Anthropic's adoption roadmap therefore says the foundation phase, the first of its three rollout phases, is about getting Claude Science next to the right data and compute rather than standing up cloud tenancy.

For most research organizations, the roadmap says, this comes down to two jobs. The engineer decides where the daemon will be hosted, and he confirms that scientists can reach that host from their browser. Deciding the daemon host pattern is listed among the foundation-phase actions.